**Governed portfolio data and model portfolios in Claude**

Governed access to portfolio data, analytics and workflows spanning public and private markets is what advisors get in Claude from Addepar's connector. Model portfolios, institutional analytics and portfolio construction expertise arrive by a different route, Advisor Center, through BlackRock's connector. Both are among the new connectors Anthropic released as part of Claude for Financial Advisors.